**Teammate permission prompts**

A permission prompt from a teammate in a Claude Code agent team is answered wherever it appears. That is either the lead session, the main Claude Code session that spawns teammates and coordinates their work, or a split-pane teammate's own pane. Agent teams let several Claude Code instances work together, and they are experimental and disabled by default until you set `CLAUDE_CODE_EXPERIMENTAL_AGENT_TEAMS=1` in settings.json or your environment.